**Where a progress update falls in `content`**

Within the `content` array of a Claude API response, a progress update (beta; a `thinking` block holding Claude's note about its next step) sits after any reasoning block and immediately ahead of the `tool_use` or `server_tool_use` block it introduces. Supported models such as Claude Fable 5.2 and Claude Opus 5.5 write at most 1 update per tool call and may skip any of them. Code that walks the array therefore has to handle tool calls with no update in front.